Amara runs a two-person app studio. She reads about an administrative feature, tries it against her own organization, and gets HTTP status 400. She rereads her request several times and can't find a mistake in it.

The code in the response from the Claude API's beta Organization API is `organization_not_eligible`, and it means that the feature isn't offered to this organization. The details object, `BetaOrganizationNotEligibleErrorDetails`, carries just that code:

```
error_code: "organization_not_eligible"
```

The more useful information is in the error's `message`, which takes one of two forms. It may name the kind of organization. When it names none, it says to contact your Anthropic account team. Amara reads the `message` first and, if no kind of organization appears in it, takes the question to her account team.